No storage of prompts or Claude's outputs, and caching of just the JSON schema for up to 24 hours after its last use: those are the qualified zero data retention (ZDR) terms for structured outputs on the Claude API, subject to restrictions on Covered Models. A second feature falls under them because it shares the grammar pipeline. That feature is strict tool use, set with `strict: true` on tools.